**We have a dedicated AWS account for ZDR traffic on Bedrock. Isn't routing a customer to that account enough, or does each request still need to say who it's for?**

Each request still identifies the end customer. When you offer zero data retention (ZDR) on Claude models through Amazon Bedrock, the requests you send to the ZDR account for eligible end customers carry that customer's user profile ID. The ID goes in the request body, and each end customer's requests use that customer's own ID.

The user profiles live in the Anthropic organization that you linked the AWS account to. Start sending this traffic after your Anthropic account team confirms that ZDR is on. A user profile doesn't make an end customer eligible, so check eligibility separately.